**Q: Slash commands in the Private Equity plugin for Claude? And is there one for returns analysis?**

The plugin's Claude marketplace listing shows six, and `/returns` is the one for returns analysis:

- `/ai-readiness`: scan the portfolio for the highest-leverage AI opportunities
- `/dd-checklist`: generate a due diligence checklist
- `/dd-prep`: prep for a diligence meeting or expert call
- `/ic-memo`: draft an investment committee memo
- `/portfolio`: review portfolio company performance
- `/returns`: build IRR/MOIC sensitivity tables

IRR is internal rate of return, and MOIC is multiple on invested capital. Watch the name of the meeting command: it is `/dd-prep`, while the Private Equity plugin's skill for diligence meeting preparation is called `dd-meeting-prep`.